The finance lead at an online retailer opens the monthly AI bill and finds that even questions like "what are your store hours?" are being passed through a whole team of cooperating agents.

Anthropic's guide "Building Effective AI Agents" warns about this. Multi-agent systems, where several specialized agents divide a task, deliver power on complex work, but the guide says that power comes with proportional complexity in both architecture and operational costs. They consume tokens rapidly, so they require tasks whose business value justifies the added cost.

The guide's advice is to design the system to scale effort appropriately, so that simple queries don't trigger expensive multi-agent workflows. For the retailer, a store-hours question should not set off the full team of agents.